`/domain-modeling`, `/improve-codebase-architecture` and `/wayfinder` are skills in Matt Pocock's Skills, a plugin listed in the Claude marketplace.

```
/domain-modeling
/improve-codebase-architecture
/wayfinder
```

The first, `/domain-modeling`, refines a project's terminology. The second, `/improve-codebase-architecture`, is for architecture optimization. The third, `/wayfinder`, plans large work that spans multiple sessions.